**Finding out whose cost a row shows**

Every row in the legacy Claude Enterprise per-user cost report belongs to one user account, and the response says which one. It supplies a tagged user ID in `user_id`, an `email_address` and a `name` (either may be null), and a true-or-false `deleted` flag. No branching on actor kind is needed, since the type never varies from `"user_actor"`. In responses from `/v1/organizations/analytics/user_cost_report`, these fields are nested inside each row's `actor` object.